The Claude Platform Glossary covers key terms and concepts for working with Claude and language models. It is published at https://platform.claude.com/docs/en/about-claude/glossary. Its scope has two parts, since it addresses both Claude and language models in general. The Glossary is one of the learning resources in the Claude Platform documentation.